A machine learning intern has been asked to let Claude look up tools by meaning, and she needs to choose an embedding model. She would like something small that works in a Python notebook, and she wants to know how it gets onto her laptop.

The Claude Cookbook recipe "Tool search with embeddings" uses `all-MiniLM-L6-v2`, a lightweight model with 384-dimensional embeddings. It is loaded through the `sentence-transformers` package:

```python
from sentence_transformers import SentenceTransformer

embedding_model = SentenceTransformer("sentence-transformers/all-MiniLM-L6-v2")
```

The model is downloaded from HuggingFace on first use, so she should expect a download the first time this line runs. This embedding model is separate from the Claude model, `claude-sonnet-5-5`, which the recipe sets up alongside the `anthropic` Python client. The embeddings serve the recipe's client-side semantic tool search.